**Sealed Safety Data storage** and **Safety Case and Transcript storage** are two bucket selections for a Claude workspace on Enterprise Frontier Safeguards (EFS, in beta). The first holds prompts, responses and model reasoning encrypted in Anthropic's format. The second receives Safety Cases and Transcripts, the readable copies of prompts and responses. When a workspace uses both, select the same bucket for each. A different bucket might not receive Transcripts and Safety Cases, even if the save succeeds.